Horizon3 NodeZero is a plugin listed in the Claude marketplace, at claude.com/marketplace/plugins/horizon3-nodezero. Its tagline reads "Run NodeZero pentests, analyze exploits & verify fixes," where "pentests" is short for penetration tests. The listing page carries an "Add to Claude" button, which is how the plugin is installed.